Before submitting his team's Zoom integration, a startup founder asks what determines which Zoom operations the app may perform, and whether anyone at Zoom will look at that list.

Scopes determine it. The App Types reference in the partner-built Zoom plugin for Claude, kept in Anthropic's knowledge-work-plugins repository, explains that scopes in a Zoom General App (the modular Zoom Marketplace app type) define which API methods the app can call. It gives two properties. Scopes are restricted to specific resources, and Zoom reviews them during app submission.

That answers both of the founder's questions. The API methods available to his app follow from the scopes his team defines, each tied to specific resources, and Zoom will review those scopes when the app is submitted. Which family of scopes applies depends on the app's OAuth type: Admin uses admin scopes (`*:admin`) and User uses user scopes.